**I maintain a Claude Code plugin that ships an output style. Can it switch on by itself, or does each user have to select it?**

It can switch on by itself. Plugins ship output styles, the Markdown files that set Claude's role, tone, and response format, in an `output-styles/` directory. Add `force-for-plugin` to the style's frontmatter:

```markdown
---
force-for-plugin: true
---
```

With the value `true`, Claude Code applies the style automatically for as long as the plugin is enabled. Keep three points in mind. The field works only for plugin output styles, and its default is `false`. A forced style overrides whatever the user has put in the `outputStyle` setting. And when several enabled plugins set the field, Claude Code goes with the one that was loaded first, so yours may not be the style that takes effect.